**Memo to a project lead: what to expect when the cost search reports back**

You asked what the engineering team will hand over at the end of the eval-driven search for a cheaper configuration of our Claude-powered app, holding quality equal or better. The search finishes with a joint confirm, a final eval run in which the chosen configuration is held to pass/fail criteria called gates. Only two outcomes are possible.

**The confirm passes its gates.** We ship that configuration, and no further search rounds are scheduled.

**The confirm fails its gates.** You will receive a candid account of the best gated configuration. We will not take the confirm results and use them to launch another search for a winner. Please plan for this outcome as a legitimate ending, since the procedure prescribes it.

You also asked whether we could try a few more model and effort pairings beforehand for reassurance. Those pairings are called cells, and they are explored in a phase known as the model×effort walk. After the walk has ended, probing additional cells "to be sure" is not part of the procedure. If you want information the walk did not produce, there is one approved way to pay for it: the declared quality-reference cell. Requests for extra evidence should be directed there.

In practical terms:

- A passing confirm leads to a release.
- A failing confirm leads to an honest report, with no re-search on that data.
- A wish for information outside the walk is met by the quality-reference cell.